The robotics club at a university gets a new Claude API workspace each semester, and its organizer drafts one Terraform file that declares the workspace along with the Managed Agents resources meant to live inside it.

With Anthropic's Terraform provider, that draft needs splitting into two configurations. The provider authenticates before it plans, and the credential determines which workspace it works in. One `terraform apply` therefore can't create a workspace and also manage Managed Agents resources there.

The first configuration creates the workspace (`anthropic_workspace`) and a federation rule for it (`anthropic_federation_rule`), which lets a workload exchange its identity token for an access token in that workspace. The second configuration runs with a credential for the new workspace and holds the Managed Agents resources. Setting `workspace_id` in its provider block makes the provider stop if the credential acts elsewhere.